**Q: I've been building on the beta Messages API browser tools for a while. Can I save a ref like "ref_7" and keep using it across tabs and page loads?**

That won't hold up. A `BetaBrowserRefTarget` identifies an element on the page by a reference taken from a prior `read_page` or `find` result, and it has two limits. First, a reference is scoped to the tab that produced it, so it doesn't carry over to another tab. Second, references become stale after navigation or after a major re-render of the page. Once either has happened, a new `read_page` or `find` call is how you get current references. The target itself has two fields:

```json
{ "type": "ref", "ref": "ref_7" }
```